A freelance bookkeeper has connected an AI assistant to Kiteworks and is about to have it move a batch of invoices. Before anything changes, she wants to know which account the assistant is working as and whether that account is signed in.

The Kiteworks MCP Server answers both questions through its user information feature. This Claude marketplace plugin connects AI assistants to a Kiteworks instance using the Model Context Protocol (MCP), and it gives access to two things about the user: the current user's details and the authentication status. The details tell the bookkeeper whose account is in use, and the authentication status tells her whether it is authenticated. The feature as listed concerns the current user.